**If Claude creates something in one of my systems while prepping, it tells me afterward, right?**

Yes. The `/pre-meeting` skill in Claude for Financial Advisors tells Claude to name, in plain English in the close of its reply, anything it created or renamed in a connected system. The usual case is a portfolio saved to the analytics platform. The skill's sample wording is: "Along the way, in order to generate these materials, I created the Henderson Family — Pre-Meeting 2026-09-25 portfolio for you in [system]." This is a report and not a second request for approval. Claude gives it unprompted, one short line per write, only for writes that actually happened, and says where the item lives because the plugin has no tool that deletes it.